Microsoft Foundry (hosted on Azure) has a four-model list for preserved thinking, against nine models for Microsoft Foundry (hosted on Anthropic). The Azure-hosted four, available through the Messages API, are Claude Opus 5.5, Claude Sonnet 5.6, Claude Sonnet 5.5, and Claude Haiku 5.5. Claude Opus 5.6 and the Claude Fable and Claude Mythos models appear only on the Anthropic-hosted list. Preserved thinking determines whether Claude can use a thinking block that your code returns from an earlier turn.